Extending a Claude Managed Agents agent with a tool you define yourself takes one more dict in the `tools` argument of `client.beta.agents.create` (Python SDK). For a test runner, the dict names and describes the tool, requires a string path, and sets the `auto` permission policy, under which a call may pause for your decision (never approve every paused call). Its `type` is `custom`:

```python
run_tests = {
    "name": "run_tests",
    "description": "Run the test suite",
    "input_schema": {
        "type": "object",
        "properties": {"test_path": {"type": "string", "description": "Path to test file"}},
        "required": ["test_path"],
    },
    "permission_policy": {"type": "auto"},
    "type": "custom",
}
```